**Two workers pick up the same conversation**

Suppose a job queue hands one conversation to two workers, and both send a continue request to the Claude Messages API while using message threads (beta, header `message-threads-2026-08-12`). The worker that is turned away has a choice. It can let the other worker's request finish and continue from the response `id` that request produced, or it can resend the entire conversation as a new create request. The rejection uses no tokens, has status 400, and is identified by the `error_code` `thread_continue_in_flight`.